**What do the workflow size options in Claude Code mean?**

*small / medium / large / unrestricted: how many agents is each?*

These are the values of the size guideline, which tells Claude how many agents to aim for when writing a dynamic workflow (a script that orchestrates subagents):

| Value | Claude's target |
| :- | :- |
| `small` | Fewer than 5 agents |
| `medium` | Fewer than 10 agents |
| `large` | Fewer than 50 agents |
| `unrestricted` | No guideline; Claude sizes the workflow to fit the task |

So `large` still has a target, under 50, while `unrestricted` removes the target altogether. The counts are advice to Claude and a prompt can override them. Runtime agent caps remain in force under every value, including `unrestricted`.